**Detaching a bucket in Python and reading back the setting**

To release a customer-owned Amazon S3 bucket from a Claude workspace on Enterprise Frontier Safeguards (EFS, in beta) and see the resulting setting, send an Admin API update and inspect the workspace that comes back. Anthropic might turn down a detach if Anthropic Human Review stays off, so the request re-enables it with `human_review` type `enabled`. The storage setting is at `inference_data_privacy.safeguards_storage.type`, and the Python SDK method is `client.beta.organization.workspaces.update`.

```python
client = anthropic.Anthropic()

workspace = client.beta.organization.workspaces.update(
    "wrkspc_01JwQvzr7rXLA5AGx3HKfFUJ",
    inference_data_privacy={
        "safeguards_storage": {"type": "internal"},
        "human_review": {"type": "enabled"},
    },
    betas=["efs-2026-10-01"],
)

privacy = workspace.inference_data_privacy
if privacy and privacy.safeguards_storage:
    print(f"safeguards_storage: {privacy.safeguards_storage.type}")
```